Two people are on opposite sides of their respective transactions. An investment banker advising a seller wants to see which bidders have been opening files. A diligence lead working for a buyer has found a gap in a target's accounts and wants to ask about it.

The Intralinks DealCentre AI MCP server, which connects Claude directly to a user's deals on Intralinks' DealCentre AI platform, has a transaction-management capability for each role. On advisor-side deals, it supports reviewing buyer and third-party document activity, namely views and downloads, which suits the banker. On buyer-side deals, it supports submitting or proposing due diligence questions, which suits the diligence lead. The side of the deal determines which capability applies. The server's tool list includes `get_deal_activity` and `submit_question`.